**Q: I've got a mockup and nobody around to review it this week. Can Anthropic's Design plugin give me feedback, and what do I have to hand it?**

Yes, use the `/critique` slash command in the Design plugin from anthropics/knowledge-work-plugins:

```
/critique
```

Then share the design in one of three forms: a Figma link, a screenshot, or a description. The command returns structured feedback on four things, which are usability, visual hierarchy, consistency and accessibility. A screenshot or description is enough to run it standalone, with no integrations set up. If you connect the Figma MCP, the connector that links the plugin to Figma, `/critique` can pull designs directly.